`dd-checklist`, a skill in the Private Equity plugin for Claude, generates and tracks comprehensive due diligence checklists ("dd" stands for due diligence). Each checklist is tailored to three things: the target company's sector, the deal type, and the complexity. According to the plugin's listing, the skill covers all major workstreams and comes with request lists and status tracking.